ABC Legal's job-verification agent checks every incoming job against the courts. It navigates a court website in a browser, confirms that the hearing or case is filed appropriately and actually occurring on the stated date, then adjusts the job, flagging jurisdictions, courts and statute-of-limitations timeframes. A second agent, the Attorney Coverage Agent, works the network of attorneys to get hearings covered: it checks availability, emails attorneys and reads their replies on availability and pricing so a coordinator can confirm coverage. Both belong to the legal document delivery company's Claude Managed Agents fleet.